**Troubleshooting: 403 `permission_error` naming an STS action on Claude Platform on AWS**

*Symptom.* A call to the Claude API through Claude Platform on AWS fails with a 403 `permission_error`. The message names `sts:GetWebIdentityToken` or `sts:TagGetWebIdentityToken`, although the caller's custom IAM policy allows `aws-external-anthropic:CreateInference`.

*Cause.* The gateway asks AWS Security Token Service (STS), acting as the caller, for a JWT to pass to Anthropic. Every calling principal needs both STS permissions, with SigV4 or with an API key, and a hand-written policy has them only if its author added them.

*Fix 1: attach a managed policy.* AWS publishes five for typical access needs: `AnthropicLimitedAccess`, `AnthropicReadOnlyAccess`, `AnthropicFullAccess`, `AnthropicInferenceAccess`, and `AnthropicSelfHostedEnvironmentAccess`. The first three in that list come with both STS actions included. Check the other actions a policy grants before attaching it.

*Fix 2: extend the custom policy.* Add these two entries to its `Statement` array:

```json
[
  {
    "Effect": "Allow",
    "Action": "sts:TagGetWebIdentityToken",
    "Resource": "*"
  },
  {
    "Effect": "Allow",
    "Action": "sts:GetWebIdentityToken",
    "Resource": "*",
    "Condition": {
      "ForAnyValue:StringEquals": {
        "sts:IdentityTokenAudience": [
          "https://api.anthropic.com",
          "https://platform.claude.com"
        ]
      },
      "StringEquals": {
        "aws:CalledViaLast": "aws-external-anthropic.amazonaws.com"
      }
    }
  }
]
```

The condition permits the token request only when the gateway makes it and names one of Anthropic's two audiences. Those three managed policies apply the same restriction.

*A related failure.* If every request from the account fails with a federation error, outbound web identity federation may not be enabled. That step is performed once for each AWS account that has not used Claude Platform on AWS before.